Noteplan, the MCP server in the Claude marketplace for the NotePlan app on macOS, reaches beyond notes into scheduling. According to its listing, it can "Manage calendar events and reminders via native macOS integration." Two kinds of item are named there, calendar events and reminders, and the stated means of managing both is integration native to macOS.